**`starting_at` and `ending_at` limits**

`starting_at` and `ending_at` bound a request to the Usage and Cost Analytics API (beta), under limits that the legacy Usage and Cost API, which took any date range and paged forward by bucket, didn't have. `starting_at` must be on or after January 1, 2026, and within the last 456 days. A request spans at most 31 days, or 24 hours with `1m` buckets. `ending_at` is required whenever `time_bucket_width` is set. Longer ranges must be split into several requests.